A neighborhood tool-lending app wants to send its own confirmation link to anyone whose address hasn't been confirmed. The developer wrote a check that fires when the verification flag equals `false`, and in testing it never fires.

It never will. In signing in with Claude, a Beta Service, the `email_verified` claim of the ID token (the signed JWT describing the person) has two states: `true` or absent. The value `false` is never sent. The claim also depends on the `email` scope, so the authorization request needs something like `openid email`.

At sign-in, the lending app should trust the address as verified only when `email_verified` is `true`, and treat a missing claim as unverified. That rule is for sign-in tokens. An ID token from a refresh never has the claim, and its absence there doesn't show whether the address is verified.